**Q: Since our Primary Owner applied the HIPAA configuration to Claude Code and Cowork, Claude has stopped recommending connectors, skills and plugins to add. Is there a single toggle that brings all of that back?**

There isn't, because the two kinds of suggestion are treated differently. On a HIPAA-ready Claude Enterprise plan with the configuration applied to Claude Code (local mode) and Cowork (local mode), Claude's suggestions of connectors to add are not available at all. Suggestions of skills and plugins can return: they stay off until an Owner turns on the setting named Skills, found in Organization settings > Plugins & skills, in the "Policy" tab. Even then, Anthropic's Business Associate Agreement (BAA) does not cover skill and plugin suggestions.